**I uploaded my custom Skill on claude.ai yesterday, but it isn't available when I call the Claude API. How long does syncing take?**

There's no sync to wait for. Custom Agent Skills don't carry over between surfaces, so the copy on claude.ai stays there until you upload the Skill separately to the API, using the Skills API (`/v1/skills` endpoints). The reverse also holds: a Skill uploaded through the API won't show up on claude.ai. Claude Code is a third, independent place, where Skills live on the filesystem, apart from both claude.ai and the API. Each surface where you want the Skill needs its own copy, and you manage those copies separately.